A CI job that syncs agent definitions checked into a repository is a declarative apply loop: it owns the agent and applies the declared state. In Claude Managed Agents (beta), unconditional updates fit that case. Interactive callers have a different recommended default, which is a conditional update that fails with a 409 error if the agent has moved on. The switch between the two modes is the optional `version` field, omitted by the loop and sent by the interactive caller.